A volunteer coordinator at a food bank tracks shifts, donors and deliveries in his organization's Zite workspace. Before adding anything to Claude, he wants to know how far it reaches. Can it only look things up, or can it also change entries and work out totals?

The Zite plugin's listing in the Claude marketplace answers this in one sentence. According to that listing, Zite helps users "inspect, query, analyze, and update their private workspace data through Claude, including databases, tables, fields, records, and aggregations." The four verbs cover both reading and changing data, so the plugin is not described as read-only. The five kinds of data run from whole databases down to individual records, and they include aggregations, meaning summaries computed across records. By the listing's account, both his lookups and his updates fall within what the Zite plugin helps with.